**Two MCP servers, two different OAuth clients. Where do the settings for each one go in the MCP Inspector?**

Put them in each server's `oauth` block in the MCP Inspector's catalog file. That block belongs to one server and holds:

- the client id and client secret for that server
- the scopes
- the enterprise-managed flag
- DPoP, the option for sender-constrained tokens
- the step-up policy, which governs what happens when a request needs scopes the current token lacks

As an example, this entry turns on DPoP for a single server:

```json
"oauth": { "dpop": true }
```

Don't confuse the block with `~/.mcp-inspector/storage/client.json`. That file stores install-level settings, namely the client metadata URL, the enterprise IdP and the web callback path.